An IT administrator at a university lab, Tomasz, looks after three aging machines: one that researchers log in to over SSH, one that serves instrument data over SFTP, and an internal HTTPS site. Researchers have Claude reach all three from Cowork tasks, and he wants to know whether anything needs attention before next term.

It might. Starting January 4, 2027, the shell commands that Claude runs in a Cowork task's virtual machine might not connect to servers that support only finite field Diffie-Hellman key exchange or DSA keys. Repositories on Azure DevOps or AWS CodeCommit have their own fix, which is to use `https://` URLs instead of SSH remotes. Tomasz's machines are neither, so the work happens on the servers. He checks what each SSH, SFTP and HTTPS server supports and updates any that offers only those older methods.